**Q: What did the new look in the Claude Code VS Code extension gain in version 2.1.334, and how do I leave it if I don't like it?**

To leave, use "Turn off new look…", which Claude Code 2.1.334 (December 1, 2026) added to the new look's command menu. That release also added these features to the new look:

- Remove, Edit and Send now for queued messages.
- A Try again button under replies that failed on a server error, overload or lost connection.
- Quote and Side question for text selected in a reply, as buttons, in the right-click menu and in the Command Palette.
- Mermaid diagrams in Claude's replies, with Show source to read their text and a button that opens them in an editor tab.